An online furniture store finds that an internal script for drafting product blurbs is eating the reserved Claude API capacity meant for its customer chat. Nobody told the script to use that capacity.

The store holds a Priority Tier commitment for Claude Opus 4.8, a per-minute token allowance for prioritized requests. Such commitments are no longer sold, but existing ones still work. With one in place, Messages API requests use Priority Tier by default. Setting `service_tier` to `"standard_only"` restricts a request to standard capacity, so the script can opt out. In the Python SDK:

```python
client = anthropic.Anthropic()

message = client.messages.create(
    model="claude-opus-4-8",
    max_tokens=1024,
    messages=[{"role": "user", "content": "Draft a blurb for an oak bookshelf."}],
    service_tier="standard_only",
)
print(message.usage.service_tier)
```

The chat code can leave the parameter unset and keep the default, `"auto"`.